**Does `create_stream` take a token cap as an argument?**

*Assumed I'd pass the maximum output length as a second argument when opening the stream. Rust SDK, Claude API. Is that how it goes?*

No. The cap, `max_tokens`, belongs to the request params, and `create_stream` receives those params as its argument. Call `max_tokens` on the params and rebind the result under the same name before opening the stream:

```rust
let params = params.max_tokens(64000);
let mut stream = client.messages().create_stream(params).accumulate().await?;
```

The first line shadows the earlier `params` with a version that carries the limit, and the second line sends it. A value like 64000 calls for streaming anyway, since above 21,333 the Rust SDK's non-streaming `create()` fails before sending under the default timeout.